**Claude Desktop Code tab: parent settings and gateway `code` settings**

The Claude Desktop Code tab has a special case for parent settings, which are the managed settings a host application passes when it launches Claude Code. In a Code tab session where a gateway's `code` settings apply, Claude Code merges parent settings with the admin policy by default. In general, the default allows Claude Code to ignore parent settings when an admin source supplies the policy. A `policyHelper`, the executable an MDM policy or managed settings file names to compute managed settings at startup, can turn parent merging off.